**`--member` and `--role` in the CMEK grant commands**

`--member` names Anthropic's service account and `--role` names the permission in the gcloud CLI commands that open a Google Cloud KMS key to Claude's customer-managed encryption keys (CMEK). The member stays the same across two runs, and the role changes.

```bash
gcloud kms keys add-iam-policy-binding <your-key-name> \
  --project=<your-project-id> \
  --location=<region> \
  --keyring=<your-keyring-name> \
  --member="serviceAccount:anthropic-cmek-client-us@gcp-anthropic-cmek-clients.iam.gserviceaccount.com" \
  --role=roles/cloudkms.cryptoKeyEncrypterDecrypter
```

The second run repeats everything with `--role=roles/cloudkms.viewer`. Both runs are required.